**The project creator role in Claude projects**

The project creator holds the highest of the three permission levels in a Claude project, above "Can edit" and "Can view." Creators control everything in the project and decide who sees it. They can share it with specific people, make a private project visible to the entire organization, modify permissions or remove access. Sharing within an organization is a feature of Claude for Work plans (Team and Enterprise).